If your GitHub pull request conflicts with its base branch, you may see the base branch merged into yours, and such a merge can also happen when your branch is only behind. Lockfiles and generated files get regenerated. In repositories where it is turned on, these are the aims, absent instructions from you, of the Claude Code agent called PR Steward.